**Test cases for the end of a subtitle job**

A film distributor's agent reviews subtitle files for a back catalog. The developer has tested only the happy path, and her state machine requires a paused job to resume before it can finish.

These jobs are workflow runs in Claude Managed Agents (beta). A workflow is a program that the agent writes to run many agents, and a run executes it. A running run has five ways to end, each worth a test:

1. The workflow completes.
2. The agent stops the run.
3. The run fails.
4. Its lifetime passes.
5. The session is archived.

Her state machine also needs a direct path from idle (paused) to ended. An idle run can end without ever resuming, for example when the agent stops it or the session is archived. In her code, `workflow_run.status_ended` must be accepted from either state.